One failed event send is enough to end the simple Python streaming loop for custom tools in Claude Managed Agents, and so is one tool that raises an error. To keep going through both, use the reference custom tool loop. It handles tool errors, and after a failed send it waits 10 seconds and tries again. Some failures are not retried: 401 and 403 are raised, and other statuses below 500, apart from 408, 409 and 429, cause the event to be dropped.

```python
status = getattr(error, "status_code", None) or 500
if status in (401, 403):
    raise
if status < 500 and status not in (408, 409, 429):
    print(f"Send refused, so dropping it: {error}")
    return
print(f"Send failed, retrying in 10 seconds: {error}")
await asyncio.sleep(10)
```